Key handling, a `pyautogui` backend and `sandbox-exec` are all Mac-specific in one of Anthropic's Claude computer-use demos, which is why macOS is the only platform it targets. No Docker container is involved, since the demo runs locally on the machine, and neither a Linux version nor a containerized version falls within its scope. This teaching-oriented demo is the computer-use-best-practices quickstart, found in the GitHub repository anthropics/claude-quickstarts.